A small studio that builds tools for musicians has always labeled releases informally, with tags such as `v1.0`. Before listing their Model Context Protocol (MCP) server, the lead developer asks whether they must adopt a particular numbering scheme. The MCP Registry, currently in preview, does not force one. It supports any version string format in `server.json`, with one exception: strings that look like ranges of versions, such as `^1.2.3` or `1.x`, are prohibited. The recommended best practice is semantic versioning, defined at semver.org, which gives strings like `1.0.0`. The reason to prefer it is sorting. The registry tries to parse each version as a semantic version to order releases, and a string it cannot parse is always marked "latest".